An engineer building an internal HR chatbot has pasted a few question-and-SQL pairs into his prompt. They show finished queries, but he wants them to show how a person gets from the question to the query.

The Claude Cookbook guide "Text to SQL with Claude" (published September 23, 2024) does this with few-shot examples, meaning worked samples placed in the prompt, that include the reasoning. Each one sits in `<example>` tags and holds a `<query>`, a numbered `<thought_process>` and the matching `<sql>`:

```
<example>
<query>List all employees in the HR department.</query>
<thought_process>
1. We need to join the employees and departments tables.
2. We'll match employees.department_id with departments.id.
3. We'll filter for the HR department.
4. We only need to return the employee names.
</thought_process>
<sql>SELECT e.name FROM employees e JOIN departments d ON e.department_id = d.id WHERE d.name = 'HR';</sql>
</example>
```

The steps cover which tables to join, which keys to match, what to filter and what to return. He can rewrite his pairs for Claude in this shape.